**`SKILL.md`: the file that defines a skill for the Claude Agent SDK**

`SKILL.md` is the file that turns a directory into an Agent Skill, a specialized capability that Claude invokes when relevant. It combines YAML frontmatter with Markdown content. Within the frontmatter, the `description` field determines when Claude invokes the skill. A skill for the Claude Agent SDK saved at `.claude/skills/security-check/SKILL.md` has this layout:

```text
.claude/skills/security-check/
└── SKILL.md
```